A batch of several hundred invoices is being processed by dynamic workflow runs in Claude Managed Agents (beta), and the owner decides to cancel the job. The way to do it is to tell the agent, in a `user.message`, to stop its runs. The client can recognize each stopped run by a `result.type` of `"stopped"`. No event from the client terminates a run directly, and that includes `user.interrupt`, which can halt the agent's turn but leaves the runs unended.